Diego ships an editor plugin with a pop-up menu of slash commands, filled directly from the list that the agent reports. After a dependency update, his snapshot test of that menu fails because the entries have moved, and `/compact` now sits near the top.

This is an intended change in release 0.3.346 of the Claude Agent SDK for TypeScript. It changed the order of the list returned by `supportedCommands()` and of `slash_commands` in the init message. Among Claude Code's own commands, the most used ones, such as `/compact`, now come first.

Diego can keep the order as delivered, which puts the common built-in commands at the top of his menu, and update the snapshot. Any code of his that picks a command by position should look it up by name instead.